The modelcontextprotocol/ext-apps GitHub repository holds ready-to-run media and utility examples of MCP Apps, which are interactive HTML interfaces that Model Context Protocol (MCP) servers return for a host to render in the chat. The media group consists of `pdf-server`, `video-resource-server`, `sheet-music-server` and `say-server` (text-to-speech). The utilities group consists of `qr-server`, `system-monitor-server` and `transcript-server` (speech-to-text).